The **Team** table on the **Desktop usage** page lists members of a Claude Desktop third-party (Desktop 3P) deployment, one row per person. A member gets a row if they reported usage, or downloaded the organization's settings in Claude Code, during the period chosen at the top of the page. Each row shows the member's name, email, sessions, tokens, last active day, and last settings download.